**Does capitalization matter for plugin folder names? I have `Skills/` and `skill.md`, and I'm about to submit to the Claude plugin directory.**

Yes, it matters, and both names need changing. The directory's component checks confirm that Claude Code can load each hook, skill, command, and agent file in the plugin. For that, component folders and files must use the exact spelling and capitalization Claude Code expects, such as `hooks/`, `skills/`, and `SKILL.md`.

A mismatch blocks the plugin; it isn't just a warning or a reviewer hold. Rename `Skills/` to `skills/` and `skill.md` to `SKILL.md`, then select **Validate** in the developer portal to check the result before you submit.